**Why some connector submissions take a variable amount of time**

The wait after submitting a remote MCP server or MCP App to Claude's Connectors Directory can depend on the volume of the review queue. The cause is that a portion of submissions get a review from a person on top of Anthropic's automatic policy compliance scan, and the duration of those human reviews changes with queue volume. An author who is waiting can follow the status at claude.ai/directory/manage, the developer portal, and can send escalations to `mcp-review@anthropic.com`.